**Getting JSON or a detailed report in the right shape**

A developer who needs Claude to return a JSON object, or a detailed report laid out a particular way, can go beyond a written description of the format. Including a sample input along with a complete, well-formed output lets Claude see exactly what a good result is. Structured output of this kind is an area where the method is particularly valuable. The method is providing examples in the prompt, known as one-shot prompting with a single pair and multi-shot prompting with several.